# Meeting minutes: choosing a workspace for a model that requires data retention

**Context.** The organization uses Claude Platform and has three workspaces on Legacy ZDR (ZDR means Zero Data Retention). One service wants to call a model that requires data retention.

**1. Can the current workspace call the model?**
Only with Anthropic's authorization to use that model under Legacy ZDR. The organization doesn't have it, so requests to the model fail.

**2. Where else can the requests come from?**
Two options were recorded:

- A workspace on Enterprise Frontier Safeguards (EFS), the beta in which Sealed Safety Data is written to storage the organization owns.
- A workspace on Anthropic-managed storage. Anthropic stores encrypted copies of prompts and responses there, so such a workspace is not on EFS. Enterprise Data Controls keeps a workspace on this storage. On Claude Platform it still allows a customer-managed key and turning off Anthropic Human Review.

**3. Does EFS disturb the other services?**
No. Claude Platform enables EFS one workspace at a time. Any workspace left alone keeps its setup, and that includes the ones on Legacy ZDR.

**4. Can EFS be limited to the new model inside a shared workspace?**
No. In an EFS workspace, every request to every model falls under EFS, including models with no data retention requirement. Applying EFS to part of the traffic takes separate workspaces, with the workspace chosen by API key or workspace ID.

**Decision.** The service's calls to the new model go to a separate EFS workspace, selected by API key. Its other calls stay in the existing Legacy ZDR workspace.

**Noted for later.** Using the Cyber Verification Program from a Legacy ZDR workspace would need a data retention exemption that covers the program.